Rafael's agent prioritizes outage reports for a hosting company, where a wrongly ranked ticket is costly. His new prompt looks good in testing, yet he is reluctant to move every customer onto it at once.

For higher-stakes agents on Managed Agents, the recommended approach is to route a fraction of traffic to the new version and compare results before promoting it fully. Each session chooses its agent version, so versioning can effectively serve as a feature flag, a switch that exposes a change to only part of the traffic.

Rafael's service picks a number per session and passes it through the beta Python SDK:

```python
session = client.beta.sessions.create(
    agent={"type": "agent", "id": AGENT_ID, "version": version},
    environment_id=ENV_ID,
)
```

Most sessions get the current version and a small share get the candidate. If the comparison favors the candidate, he updates the production pin; otherwise those sessions return to the old number.